Tomás, a freelance tester, asks Claude for a TestDino audit of a client's Playwright specs and is impatient to see a grade straight away. He wonders why a lookup has to come first. The TestDino plugin's `testdino-audit` skill requires it: Claude is told to fetch the audit context from the TestDino MCP server, and not to write findings, a score or headings before that call returns. The review that follows is done using the returned context. The fetch is read-only. With the current tools it is `get_audit_report` with this parameter:

```text
action: "context"
```

If only the legacy `test_audit` tool is available, Claude calls it with the following, and no `score`:

```text
action: "analyze"
```

Leaving out `score` matters in the legacy case, since `action: "analyze"` plus `score` and `markdownReport` is how a finished report is submitted.